# How to clean up stored data when retiring a Claude Platform application

Some Claude Platform resources expire without any action from you, and others stay until you remove them. Work through these steps when you shut an application down. ZDR means zero data retention.

**Step 1: Delete Managed Agents transcripts.** Sessions in Claude Managed Agents (`/v1/agents`, `/v1/sessions`, `/v1/environments`) are stateful resources, and their transcripts persist until you delete them. Managed Agents and all its sub-features are ineligible for HIPAA readiness. They are also ineligible for ZDR, apart from self-hosted Managed Agents under Legacy ZDR.

**Step 2: Delete user profiles.** Data sent to `/v1/user_profiles` is retained according to standard policy until the profile is deleted. A profile is metadata about one of your end customers and holds no prompts or outputs. The API is not ZDR eligible and is not a HIPAA-eligible service. HIPAA-enabled organizations can use it, but must keep protected health information (PHI) out of the profile data.

**Step 3: Let message threads lapse.** A thread, used through `thread` on `/v1/messages`, is deleted no more than 1 hour after its last use. Until then its conversation, system prompt and tools stay in memory, encrypted under a server-managed key, and are never written to durable storage. Message threads are rated No for both ZDR and HIPAA despite this short lifetime.

**Step 4: Raise anything else with Anthropic.** Your Anthropic account representative is the contact for deletion options on features that are not ZDR eligible. If you're unsure whether your organization has a Legacy ZDR arrangement at all, check your contract terms or ask the same representative.